The QuickDesign Claude Code plugin is installed from inside Claude Code by adding the `ottasilver/quickdesign-cli` marketplace and then installing the plugin. It does not bundle the `quickdesign` binary, so actual generation still requires the npm package to put that binary on PATH:

```text
# Inside Claude Code:
/plugin marketplace add ottasilver/quickdesign-cli
/plugin install quickdesign@quickdesign

# Still need the binary on PATH for actual generation:
npm install -g @quickdesign/cli
```